`*anthropic.Error` is the error type that the Anthropic Go SDK returns when the Claude API responds with a non-success status code. It contains the `StatusCode`, the `*http.Request`, the `*http.Response`, and the JSON of the error body, much like other response objects in the SDK. It also has `RequestID`, taken from the response headers, which helps when troubleshooting with Anthropic support.

```go
var apierr *anthropic.Error
if errors.As(err, &apierr) {
	println("Request ID:", apierr.RequestID)
}
```